**Three waiting calls, one request**

Imagine a Claude Managed Agents session (beta) holding three tool calls, each marked `"ask"` in `evaluated_permission`, the field that records the permission outcome. You can settle all three in a single `events` request. Every entry points at one call by putting that call's tool-use event ID in `tool_use_id`, then states the verdict as `"allow"` or `"deny"` in `result`. A rejected call can come with your reason in `deny_message`. The event type for each entry is `user.tool_confirmation`.